Self-hosted Claude Managed Agents is the version of Managed Agents that runs on your own server instead of on Anthropic's hosted service. The server keeps the hosted service's routes, event stream, and error format, which is why the SDK works with either one. Access is by request through your Anthropic account team. Some capabilities, web tools and fast mode among them, also depend on the inference provider that the server uses. Check an application against the feature differences before you move it.